An airline's baggage-tracking assistant opens chats in a staging workspace during a gradual rollout, then routes later turns through production credentials. Every handed-over chat fails with a 404.

The assistant relies on message threads, a beta feature (header `message-threads-2026-08-12`) in which Claude Platform holds the conversation between Messages API requests. A thread belongs to the identity that created it. A continue request, meaning one that sends only new messages and a previous response `id`, receives `thread_not_found` when it comes from a different organization, workspace, user or service account. If a workspace key (legacy) created the thread, that same key has to carry it to the end.

Pin each chat to one workspace and one API key, user or service account. On Claude Platform on AWS, sign all of a thread's requests with credentials for the creating IAM role or IAM user.